**Hook warnings added in Claude Code 2.1.329**

Hooks got two new warnings in Claude Code 2.1.329 (November 19, 2026). The trust dialog gained a warning that says where a folder's hooks are declared. Separately, in Claude Desktop and other non-interactive hosts, a warning was added to the conversation for the case in which hooks in managed settings fail to load.